The key `'type'` appears twice in a Claude Managed Agents environment `config` written in PHP, at two levels. At the top, `'type' => 'cloud'` sets the environment type. Inside the nested `'networking'` array, a second `'type'` takes a value such as `'limited'`, next to two booleans, `'allow_package_managers'` and `'allow_mcp_servers'`.

```php
$environment = $client->beta->environments->create(
    name: 'my-dev-env',
    config: [
        'type' => 'cloud',
        'networking' => [
            'type' => 'limited',
            'allow_package_managers' => true,
            'allow_mcp_servers' => true,
        ],
    ],
);
```